# Questions admins ask about approving spend limit increases in the Claude API

**What changes when I call the Approve Spend Limit Increase Request endpoint?**
The member who asked gets a per-user spend limit at the `amount` you send, and the pending request moves to status `approved`. The limit is written for that requester.

**Do I have to say which period the new limit covers?**
No, `period` is optional. Leave it out and the default is the period the member was blocked on, so someone stopped by a weekly cap gets a weekly limit. To choose explicitly, send `"daily"`, `"weekly"` or `"monthly"`; the parameter also accepts null.

**Will the member hear about it?**
Anthropic sends the requester an email unless the boolean `suppress_notification` is set in the body.

**How can I tell later who approved or denied a request?**
Read `resolved_by`. It holds one of two kinds of actor: a user within the organization, or a scoped Admin API key acting on behalf of the organization. A user entry can have null `name` and `email_address` for two reasons, an unavailable account or a deleted one. The `deleted` flag separates them, since it is true for deleted accounts alone.

**Should I check `is_enabled` on the member's new limit?**
It will read `true`, as it does for every limit except the `organization` one. The field is read-only, and on the `organization` limit it turns `false` when extra usage is switched off for the organization. The configured `amount` survives that switch and applies again when extra usage is switched back on.